# Porting GKE operating notes to Amazon EKS or a generic cluster

Notes written for self-hosted Claude Managed Agents on Google Kubernetes Engine (GKE) need edits in three places for another cluster.

**Setup.** Both targets need the upstream Agent Sandbox controller with its extensions and a network plugin that enforces NetworkPolicy. For `platform: eks` in `cma-values.yaml`, register gVisor's `runsc` on a node group as a containerd handler called `runsc`, which the chart's `gvisor` RuntimeClass points to. Apply the label `cma.anthropic.com/sandbox-node=true` and the taint `cma.anthropic.com/sandbox-node=true:NoSchedule`. For `platform: generic`, meaning any cluster besides GKE, EKS, and AKS, set `runtimeClass.name` to a RuntimeClass for gVisor or another sandboxed runtime.

**Retention.** Complete values files are in the release archive's `kubernetes/chart/examples/`. The EKS one deletes a session's files after 7 idle days, whereas the chart's default `dispatcher.retentionDays` of `0` turns that cleanup off. Keep the value above the longest wait for a message plus the longest outage, because deletion leaves the next sandbox only new repository clones in `/workspace`.

**Manual cleanup.** The search of the dispatcher's 5-minute log lines, which give IDs after `session_id`, is unchanged, but `sandboxes` becomes `sandboxclaims`:

```bash
kubectl -n cma logs deployment/cma-dispatcher --since=6m \
  | grep "could not check the claim's session" | grep "403 Forbidden"
# Still unlisted 5 minutes later? No output here means the volume is gone.
kubectl -n cma get sandboxclaims -l anthropic.com/session-id=<session-id>
# Port forwarded, ANTHROPIC_API_KEY set:
ant --base-url http://127.0.0.1:8400 beta:sessions retrieve --session-id <session-id>
kubectl -n cma delete sandboxclaims -l anthropic.com/session-id=<session-id>
```

Run the last line only after `404 Not Found` with `Session not found`, since a printed session isn't deleted. It removes the files unless the reclaim policy is `Retain`.